**Q: I assumed Claude Managed Agents could be fully self-hosted from day one. Was that the case?**

No, the hosting options arrived in three stages. Anthropic first launched Claude Managed Agents as a hosted service on the Claude Platform, with Anthropic running the infrastructure. It then added self-hosted sandboxes for teams who needed their code to stay in their own environment; a sandbox is the place where the agent's code runs. Self-hosting of the whole service came third, announced in private beta on November 12, 2026. Only at that stage did the harness, sandboxes, credentials, and session history all move into the customer's own cloud or on-premise environment.